A kindergarten teacher opens her lesson by reading aloud and talking with the class, so the children have nothing to read at the start. She wonders how a generated plan records an opening like that. In Anthropic's `k12-lesson-plan-creation` skill (GitHub repository anthropics/k12-teacher-skills), the English language arts mapping for `lesson.json` registers the anchor text, meaning the text the lesson centers on, or the shared writing prompt as `shared.anchor_task`:

```
{teacher: <how to introduce/read it aloud>, student: <the task as the student reads it,
or null when the launch is purely oral>}
```

The `teacher` field says how to introduce the text or read it aloud. The `student` field holds the task in the words the student reads. Because her launch is purely oral, `student` is null and her directions sit in `teacher`.